An online furniture marketplace rewrites thousands of product descriptions overnight in bulk jobs, and the jobs are finishing later than the catalog team wants. A developer plans to add the quicker-output switch that made the site's live chat feel snappier.

That switch is Claude's fast mode, `speed: "fast"`, which gives up to 2.5x higher output tokens per second on models such as Claude Opus 5.5. It can't be applied here, because fast mode is not available with the Batch API. A second exclusion matters for planning too: fast mode is not available with a Priority Tier commitment. Descriptions that truly need fast output have to go through ordinary Messages API requests with `speed: "fast"`, at premium pricing and outside any Priority Tier commitment. The rest can remain in the Batch API without fast mode.